The cold-start-interview skill of Anthropic's privacy-legal plugin (claude-for-legal) tells Claude not to let the user skip the controller/processor question during setup. When a user isn't sure which role the company plays, Claude is to walk through it with this test: "When your customer's user data comes into your system, whose privacy policy governs it — yours or the customer's?"